Lessons, birthdays and languages that the user is learning are the three uses Pagespool claims for its crossword plugin in the Claude marketplace. For any of them, a person asks Claude for a puzzle based on a topic, a list of words or a person and prints the resulting sheet. According to Pagespool's listing, the plugin that works for these occasions is Crossword Puzzle Maker.